One Kubernetes cluster at a furniture retailer hosts the storefront, a batch image resizer, and several experiments by contractors. The same issuer signs tokens for all of them. Only the storefront's account service should be able to act as the app that logs shoppers in with Claude.

For signing in with Claude (a Beta Service), `auth.claude.com` accepts every token from the app's identity provider that satisfies the app's match rules. A loose rule could therefore let tokens from other workloads pass as the app's client assertions, the JWTs that authenticate a confidential client.

The rules live on the **Client authentication** tab in the Claude Console and take one of two forms: a **Subject pattern**, compared with the token's `sub` claim, or claim conditions under **Advanced match options**. The retailer should write them as narrowly as the account service allows, then click **Save**.